# Onboarding memo: search results for new platform engineers

Welcome to the team. Our products feed retrieved text to Claude as `search_result` blocks, each holding a `source`, a `title` and text content. These are the points that newcomers ask about most.

**Start by identifying the API.** Exactly two support the blocks, and they differ in where a block may sit:

| API | In a tool result | Directly in the user's message |
| --- | --- | --- |
| Messages API | Accepted | Accepted |
| Managed Agents | Accepted | Not accepted |

A tool result is what our code sends back after a custom tool, such as a knowledge base lookup, has run.

**Next, identify the platform.** If a service runs on the Claude API, on Claude Platform on AWS or on Claude Models on Google Cloud (Anthropic managed), both rows of the table are open to it. Those three have matching availability, covering the Messages API and Managed Agents with all models.

**When one code path must run everywhere, write it for the Messages API.** Search results through that API are available on the three platforms above and also on Amazon Bedrock, Amazon Bedrock (bedrock-runtime), Claude Models on Google Cloud (Google managed) and Microsoft Foundry, seven in total.

**Quote the data handling status precisely.** For HIPAA, search results have the status Eligible, and the applicable endpoint is `/v1/messages` with a `search_results` source. Zero data retention is Eligible for that endpoint too, with restrictions that apply to Covered Models.

**One construction rule catches people early.** Once a `tool_result` content array contains a `search_result`, every block in that array must be one. Mixing in other block types returns a validation error.